`$client->beta->sessions->create()` starts a Claude Managed Agents session in the Claude PHP SDK. For an agent that uses an MCP server, the beta call receives four arguments: a typed agent reference carrying the agent's ID and version, the environment ID, `asyncTools`, and `vaultIDs`. A vault stores credentials for MCP server URLs, and since `vaultIDs` is an array, several vaults can be attached to one session. The `::with()` call below assumes SDK 1.0.0 or later.

```php
use Anthropic\Beta\Sessions\BetaManagedAgentsAgentParams;

$session = $client->beta->sessions->create(
    agent: BetaManagedAgentsAgentParams::with(id: $agent->id, version: $agent->version),
    environmentID: $environment->id,
    asyncTools: ['type' => 'enabled'],
    vaultIDs: [$vault->id],
);
```